`managedMcpServers` holds the managed MCP (Model Context Protocol) servers configured for Claude Desktop on third-party (3P), and each entry adds hosts that the perimeter firewall must allow. The first is the host of the server URL. If they are configured, the host of `oauth.authorizationServer` and `login.microsoftonline.com` are needed as well. An entry for Google's Gmail server also requires `gmail.googleapis.com`.